**The `{workspace}` segment in a Managed Agents trace URL**

`{workspace}` in `https://platform.claude.com/workspaces/{workspace}/agents/sessions/{session_id}` identifies the workspace that the API key belongs to. The value `default` is correct only when that workspace is the organization's Default workspace; any other workspace needs its ID. A Claude Managed Agents session response carries no workspace field, and the Anthropic Console offers no session route that works without a workspace. Copy the ID from the Console URL bar, or expose it as a config value next to the API key.